`ListInventoryReports` is the `s3:ListBucket` grant on `anthropic-efs-${RoleDigest}-verify`, the role for "Test setup" and later checks on a customer-held S3 bucket under Enterprise Frontier Safeguards (EFS) on Claude Platform. It covers only the `inventory/*` and `safeguards-data/inventory/*` prefixes. Three read-only statements let the same role inspect bucket settings: `ReadBucketTags`, `ReadIntelligentTieringConfiguration` and `ReadBucketConfiguration`. The last includes `s3:GetBucketLocation`, `s3:GetBucketOwnershipControls`, `s3:GetBucketObjectLockConfiguration`, `s3:GetBucketRequestPayment`, `s3:GetReplicationConfiguration`, `s3:GetMetricsConfiguration` and `s3:GetInventoryConfiguration`.